OpenText SDP, the Model Context Protocol (MCP) server for OpenText delivery products listed on the Claude marketplace, supports two methods of authentication: OAuth 2.1 and API access keys. Its listing ties these methods to access control, stating that "every action respects the user's existing workspace permissions." By that account, an AI tool working through the server acts within the permissions that the user already holds in the workspace.